**Do new custom roles in Claude Enterprise start with connectors blocked? I assumed I'd have to opt each one in.**

They don't start blocked. A freshly created custom role defaults to "Needs approval" on every connector, meaning the connector's tools are available and members confirm each call. The create-role flow takes you through the Connectors tab, so this default is in front of you before you save.

From there, adjust each connector in either direction: raise it to "Always allow," or lower it to "Blocked" to hide it from members with that role. The default for new roles differs from what happens to roles that already exist when Anthropic enables connector permissions for your organization, since those are seeded with "All connectors" at "Always allow."